# Decision guide: blocking network requests from Claude Code mods

Mods are plugins that run code inside Claude Code, and they make network requests through `$.http.fetch` in the mods API. Several controls look as if they would stop those requests, but they differ in reach.

| Control | Effect on `$.http.fetch` |
| :- | :- |
| The organization's policy doesn't allow WebFetch | Claude Code refuses the request from every mod |
| `CLAUDE_CODE_DISABLE_WEB_FETCH` | The WebFetch tool is off, and mods can still fetch |
| A `WebFetch` deny rule, in managed settings or any other settings file | Mods can still fetch |
| `CLAUDE_CODE_DISABLE_NONESSENTIAL_TRAFFIC` | Stops only mods built into Claude Code and any request carrying the session's Anthropic credentials |

The last row depends on the version. Before v2.1.288, `CLAUDE_CODE_DISABLE_NONESSENTIAL_TRAFFIC` stopped the requests of every mod. From v2.1.288, a mod installed by the organization or by its users can still make them.

**If you want no user-installed mods at all,** set the `allowManagedModsOnly` option in managed settings. Mods that users install are refused, so they make no requests.

**If users should keep their mods but lose `$.http.fetch`,** write a policy mod, meaning a mod of your own that watches or refuses what other mods do. Hook `http.fetch` in it and refuse requests that come from users' mods. Attach a `.catch` handler that refuses as well, because Claude Code skips a hook that fails and the request then goes ahead.

**If the concern is any network access from a loaded mod,** none of the request-level controls is enough. The WebFetch policy, both environment variables, deny rules and an `http.fetch` hook all leave out a program that the mod starts with `$.process.run`. Such a program reaches the network with the user's own access.